**I'm new to this. Am I right that Anthropic's HR plugin comes with Google Calendar and Slack, and that the Microsoft tools for scheduling and messaging are alternatives?**

Yes, that matches how the HR plugin (`human-resources`) in Anthropic's knowledge-work-plugins repository is set up. Its calendar category, written `~~calendar` in plugin files, includes a Google Calendar MCP server and lists Microsoft 365 as another option. Its chat category, written `~~chat`, includes a Slack server and lists Microsoft Teams as another option. Each placeholder stands for the tool the user connects in that category, so `~~chat` can mean Slack for one team and Microsoft Teams for another.